**How many tools does a desktop agent involve?**

Approving a desktop action in the Python or TypeScript SDK means judging a call from its tool and its input, because the `confirm` callable does not receive the screen. The tools those calls draw on number 17 in total, and together they give Claude screenshots of a desktop plus mouse and keyboard control. These 17 make up the computer use tool, which the SDK's beta computer toolset class runs against a desktop the developer provides.